The date March 1, 2026 shows up in two formats when configuring one of Anthropic's server tools on the Claude API. The required beta header writes it with hyphens, as `advisor-tool-2026-03-01`, while the tool's `type` writes it compactly, as `advisor_20260301`. Both strings belong to the advisor tool, which Anthropic's infrastructure runs.